Dalia oversees software for an events agency. She has configured the AI add-in that staff use in slides and spreadsheets, and she asks whether her configuration covers everyone, including a planner who also pays for his own subscription.

It covers only some sessions. Admins manage the Claude for Microsoft 365 add-in's settings in the Enterprise Admin Console, a beta announced in Anthropic's changelog on November 20, 2026. Those settings apply only to members who sign in to that organization. Members can change the add-in's connection or log in with another paid account. If a member logs in with a personal plan, for example, prompts and document content go to Anthropic. So Dalia's settings reach the planner when he signs in to the agency's organization, and they don't apply when he logs in with his personal plan.